Newly hired as a volunteer coordinator at a food bank, Dmitri has inherited an Asana workspace full of names and items he doesn't recognize. He wants to know whether Claude, connected to Asana, has tools that deal with people and with finding things. The Asana connector's page in the Claude marketplace lists two user tools, `get_user` and `get_workspace_users`, and a search tool named `search_objects`. They sit in the same list as project and task tools such as `get_project` and `get_task`. The listing describes the connector as a way to search, create, update, and track tasks, projects, and goals in Asana's Work Graph directly from Claude. Dmitri can add it with the page's "Add to Claude" button.